# How the Canopy build plan defines a finished app

Anthropic's GitHub repository anthropics/riv2025-long-horizon-coding-agent-demo was built for the AWS re:Invent 2025 demo and is now archived and unmaintained. Its file prompts/canopy/BUILD_PLAN.md specifies Canopy, a JIRA-like project management application that an autonomous coding agent is to build. The plan judges the result against five categories of success criteria: functionality, user experience, technical quality, visual design and build.

The functionality criteria describe what the app does. Create, read, update and delete (CRUD) operations must work for projects, issues, sprints, labels and components. Drag and drop must be smooth on the board and the backlog, and sprints must be created, started and completed with proper state transitions. Search must return relevant results in under 100ms, filters must execute in JQL-like syntax, and data must persist in DynamoDB through the API. Export and import must produce valid data that restores correctly, keyboard shortcuts must work throughout, and normal operation must lose no data.

The user-experience criteria describe how the app feels to use. The first page load takes under 2 seconds and later loads are instant, while views switch in under 200ms. Keyboard-only use is fully supported, empty states point users to a next action, and error messages are helpful and actionable. Mobile and tablet layouts have to be responsive and functional, although they are not the primary target.

Technical quality covers the code and its output. The build must be under 500KB gzipped, excluding charts. The plan also asks for clean, modular React components, efficient DynamoDB queries with proper global secondary index (GSI) design, no memory leaks during extended use, consistent error handling, loading states for every async operation, and optimistic UI updates where appropriate.